# Rollout checklist: distributing Claude Code plugins and settings to a team

Claude Code releases from February 2026 gave administrators and plugin authors several ways to deliver configuration. Work through these items before a rollout.

- [ ] **Decide whether the plugin carries defaults.** From version 2.1.49 (February 19, 2026), plugins could ship a `settings.json` file for default configuration.
- [ ] **Choose the npm source.** If the plugin is installed from npm, version 2.1.51 (February 24, 2026) added support for custom npm registries.
- [ ] **Decide on a pinned version.** The same release allowed a specific version to be pinned when installing plugins from npm sources.
- [ ] **Check the marketplace git timeout.** The default for plugin marketplaces rose from 30s to 120s in 2.1.51. When that default doesn't suit your repositories, configure it with `CLAUDE_CODE_PLUGIN_GIT_TIMEOUT_MS`.
- [ ] **Pick a channel for managed settings.** Version 2.1.51 allowed managed settings to be set via a plist on macOS or via the Registry on Windows. A team with both platforms uses the matching mechanism on each.
- [ ] **Plan for changes made mid-session.** Hooks are actions tied to events in a session, and 2.1.49 added the `ConfigChange` event, which fires when configuration files change while a session is running. It enabled enterprise security auditing and, optionally, blocking of settings changes.
- [ ] **Confirm installed versions.** Have each person run the command below. Everything on this list was in place by 2.1.51.

```bash
claude --version
```